**Q: We're on Claude Models on Google Cloud (Google managed), and I assumed every Claude model there has a regional endpoint. Is that right?**

No. On Claude Models on Google Cloud (Google managed), regional endpoints are offered for Claude Sonnet 4.6 and earlier models, so don't plan around one for every model.

What the platform offers starting with Claude Sonnet 4.5, Claude Haiku 4.5 and Claude Opus 4.5 is a choice of global endpoints and multi-region endpoints. A multi-region endpoint routes requests dynamically within a geographic area. For Claude 4.5 models and beyond, both multi-region and regional endpoints carry a 10 percent premium over global endpoints.